Suppose a developer evaluates a coding agent built on the Claude API, deletes the answer file from the repo, and tells the agent "don't look" for solutions. The commit history still holds the answers, and the instruction protects nothing. Sandbox files, the checked-out repo itself, a visible grader prompt and, for a model with search, the open web are the other leak routes. The eval health check that covers all of them asks that ground truth be structurally unreachable by the model being tested.